After adding firewall rules around its containers, a market-research team notices that its agent can still look things up on websites that the firewall blocks.

Claude Managed Agents (beta) self-hosted sandboxes have two paths to the internet, each controlled in a different place.

Traffic from the sandbox itself, such as a `bash` command, leaves through your network. This egress has no default restriction, so your VPC or firewall has to limit it.

The `web_search` and `web_fetch` tools run on Anthropic's servers, even for self-hosted environments, so the firewall does not apply to them. They are governed by the agent toolset, where `enabled` turns a tool off and `allowed_domains` / `blocked_domains` restrict its sites, and by the organization's web settings on the Console's Capabilities page. The team should keep its firewall rules and set those controls as well.